How long delivered Claude Platform traces are kept, and who can read them, is governed by the observability service you picked, since the data sits with that service outside Anthropic after delivery. Anthropic sends the traces, which cover Claude Platform activity in your organization, to the OTLP/HTTP endpoint you name at that third-party provider. Delivery is set up when you add an OpenTelemetry telemetry destination.